**Trade-off analysis: what web search changes for a Claude agent's code execution**

Adding web search or web fetch to a Claude Messages API request has two side effects on code execution, Anthropic's sandboxed container for Bash commands and file operations. One concerns price and the other concerns where code runs.

| Question | Request includes `web_search_20260209` or `web_fetch_20260209` (or later) | Request includes neither |
| --- | --- | --- |
| How is code execution charged? | No charge beyond standard input and output tokens | By execution time, tracked apart from tokens |
| Does the hourly rate matter? | No | Yes: $0.05 USD per hour, per container, after the organization's 1,550 free hours each month |

**The price effect.** An organization that stays under 1,550 hours a month pays no execution charge in either column. The difference shows up once timed usage passes the allowance.

**The environment effect.** Web search and web fetch turn code execution on automatically. An agent that already has a client-side shell tool, one that the application itself runs, then has two execution environments even though its developer never listed the code execution tool. One is Anthropic's container, and the other is a machine under the developer's control.

In such a multicomputer environment, Claude models that support the tool, such as `claude-sonnet-5-6`, can sometimes send a command to the wrong tool or act as if state were common to both machines. The remedy is a set of system prompt instructions that distinguish the environments, and it is especially important in this case, where the second environment arrived implicitly. An agent whose client tools run no code does not face this ambiguity.